A team may call the Claude API today and be weighing Claude Platform on AWS, Amazon Bedrock or Amazon Bedrock (bedrock-runtime) for later. If its application depends on Claude returning JSON that matches a schema sent with each request, all four of these platforms offer that capability at stable status for supported models. The name to look for when comparing them is structured outputs.